One tool could describe both a workspace and a Claude Managed Agents agent as code from December 3, 2026. Organization-level items like service accounts sat alongside agent-level items like vaults in its scope. That tool was Claude Platform's Terraform provider, a beta at launch, published in the Terraform Registry under the source address `anthropics/anthropic`.